# Choosing which subagent runs a forked Claude Code skill

A Claude Code skill that has `context: fork` in its frontmatter and names no subagent type runs on `general-purpose`, the default. Someone who wants a different configuration can pick one of the other built-in agents, `Explore` or `Plan`, or a custom subagent defined in `.claude/agents/`. The choice is written in the skill's `agent` field, for example `agent: Explore`.